The head of data at a shipping company keeps the firm's records in Snowflake and is asked by his chief executive where Claude would show up if they adopted it there, and whether staff would have to move data elsewhere to use it.

According to Snowflake's listing on the Claude Marketplace, Claude powers three Snowflake products: Snowflake CoCo, a coding assistant; Snowflake CoWork, for asking questions in plain English; and Cortex Agents, for automating multi-step data workflows. The listing says that together they give every role AI tools purpose-built for governed enterprise data. On the second question, it states that everything runs in Snowflake, which is where the data, the context and the security policies already live. He can therefore report three named products, all working in the platform the company already uses.